`FallbacksExample.java` in the Claude Java SDK repository demonstrates `BetaRefusalFallbackInterceptor`, the client-side form of refusal fallbacks. Its full path is `anthropic-java-example/src/main/java/com/anthropic/example/FallbacksExample.java`. The interceptor is intended for providers that lack server-side support. The other form available in Java is the server-side `fallbacks` parameter, which is a beta feature sent on the beta messages call. Without an opt-in, a refused Claude API request simply stops.